**Q: The Claude API rejected a big network block I tried to allowlist. How do I find out how wide a range it will take?**

The error tells you. When a range that the request adds is broader than the API accepts, the Claude API's beta IP Allowlist returns `ip_allowlist_range_too_broad` with HTTP status 400. Its `details` object has these fields:

```
error_code: "ip_allowlist_range_too_broad"
ip_range: string
min_prefix_length: number
```

`ip_range` is the rejected range, normalized. `min_prefix_length` is the shortest prefix accepted for that range's IP version, so the figure applies to the IP version of the range that failed. Replace the block with ranges whose prefix length is at least that number.